**Two long jobs and a dashboard**

A game studio's localization tool needs to check translated dialogue and, separately, audit item descriptions. The developer fears that the agent will be tied up until the first job finishes, and she has sketched her own job queue to work around it.

With dynamic workflows in Claude Managed Agents (beta), the agent writes a workflow, a program that runs many agents, and the server runs it in the background. One execution is a workflow run, and a session can have several runs open at the same time, so the dialogue check and the item audit can overlap. While a run is going, the agent that the session runs can keep working, end its turn, or check on the run. Her dashboard follows the runs by reading the session's event stream, where run events arrive.